Eligibility for a return ended up enforced within the `create_return` tool when a returns subagent was folded into the main agent. In that same change the router gained permission to answer and to call tools on its own, while the returns route and router rules were taken out. This was variant v1 of the example run recorded on 2026-10-08 for the support-desk example in the GitHub repository anthropics/single-agent-loop-kit, published by Anthropic.